**Q: The Salesforce Development plugin has a "Verified" label in the Claude marketplace. That means Anthropic has confirmed who the developer is, right?**

Yes. "Verified" is the plugin's developer tier, and the marketplace explains the tier this way: "Verified plugins come from developers whose identity Anthropic has verified." The label on Salesforce Development is therefore a statement about the identity of the developer who publishes it. The plugin itself is listed as the foundation plugin for building apps and agents on the Salesforce Platform, used by opening Claude Code in a Salesforce DX project.